The gateway at `claude.googleapis.com` belongs to Google Cloud, which handles access for Claude Models on Google Cloud (Anthropic managed). It works through three steps on each request:

1. It checks the caller's Google Cloud credentials.
2. It confirms that the caller holds the IAM permission this request needs, and Google Cloud returns HTTP 403 when that permission is missing.
3. It forwards the request to Anthropic, which validates it.